**Q: How do I remove the SSO connection from our Claude Console organization, and can I restore it if the new identity provider gives me trouble?**

The deletion can't be undone. The steps are the same for Claude and Claude Console organizations. First turn off "Require SSO for Claude" and "Require SSO for Console" if they're on, or people can be blocked from signing in until the change takes effect. Then click "Manage SSO", select "Delete connection" under Danger zone, and confirm by typing:

```
DELETE CONNECTION
```

Removing the single sign-on (SSO) connection signs out everyone with an email address on your verified domains. They can sign in via email link until you turn Require SSO back on.